**Q: Am I right that a "skill" on the Claude Platform isn't loaded all the time, only when it's relevant?**

Yes. On the Claude Platform, a skill is a folder of instructions, scripts, and templates, and Claude loads it only when a task calls for it.

Skills are a way to give an agent your expertise. In an illustration from Anthropic, an agent that handles claims follows a skill encoding the team's filing procedure. Developers upload and version their own skills through the Skills API, which is generally available on the Claude Platform, and can then attach them to any request.